Noor's support bot drives Claude Code with `-p` and `--input-format stream-json`. The first message sometimes arrives before the ticketing MCP server has connected, so she added a sleep to her launcher.

Setting `MCP_CONNECTION_NONBLOCKING` to `0` makes a non-interactive session wait for MCP servers at startup:

```bash
export MCP_CONNECTION_NONBLOCKING=0
```

Her teammate's plain scripts behave differently for a reason. In non-interactive mode (`-p`) without `--input-format stream-json`, Claude Code also waits for still-pending servers before the first turn, regardless of this variable. That wait has a longer deadline when `--mcp-config` is passed explicitly, with an exception for cached servers. Noor's streaming setup falls outside that automatic wait, so she sets the variable. The blocking startup it triggers is bounded by `MCP_CONNECT_TIMEOUT_MS`, which defaults to 5000 milliseconds.